`ANTHROPIC_WORKSPACE_ID` is not passed into the Workload Identity Federation exchange by the Anthropic CLI (`ant`) when no profile is in use. Workload Identity Federation is the Claude API authentication route for non-interactive workloads such as CI, servers and containers. If a federation rule needs a workspace ID, set `workspace_id` in a federation profile and set `ANTHROPIC_PROFILE` to that profile's name. With an existing federation profile:

```sh
ant profile set workspace_id wrkspc_01... --profile <name>
ANTHROPIC_PROFILE=<name> ant models list
```